**A shell script for a bakery chain's nightly inventory run**

An operations engineer at a bakery chain scripts a nightly job with the `ant` CLI. The job uploads stock sheets to the company's self-hosted Claude Managed Agents server, starts a session and checks its events. He wants to know which flags each line of the script needs.

File handling on a self-hosted server uses the Files API, which is in preview and returns `400` when a request uploads, lists, reads, downloads or uses a file without its beta. The `ant` CLI takes that beta through the `--beta` option:

```
--beta self-hosted-files-2026-12-09
```

Session commands need the Managed Agents beta as well, so those lines carry both:

```
--beta self-hosted-files-2026-12-09 --beta managed-agents-2026-04-01
```

The file beta belongs only on commands aimed at the self-hosted server, because the hosted service refuses it.